The owner of a restaurant takes bookings through one vendor and posts job openings through another. Both vendors offer these services over the Model Context Protocol (MCP). Her web contractor asks how software visiting the restaurant's own domain could find two services that run on other companies' platforms.

SEP-2127, the proposal created on 2026-01-21, gives an example of this arrangement using MCP Server Cards, documents that describe an MCP server's identity and connection details. Each SaaS platform exposes one Server Card per entity it hosts. The reservations platform has a card for Restaurant A and another for Restaurant B, and the jobs platform has one for Restaurant A and another for Coffee Shop B.

Restaurant A advertises its two relevant cards in an AI Catalog, which handles domain-level discovery, at `restaurant-a.com/.well-known/ai-catalog.json`. The contractor would publish such a catalog on the owner's domain.